**An admin grants a developer access to Claude**

A ticket lands with the AWS administrator at a publishing house: "Please let Priya call Claude from our development account." He hasn't done this before and wants to know what to grant and where.

Priya will use Claude in Amazon Bedrock through the bedrock-mantle endpoint, signing in as a role, which is a set of permissions in an AWS account. The admin works in IAM Identity Center, AWS's service for signing in:

1. Create a permission set, which holds the policies listing what a role may do.
2. Add the AWS managed policy `AmazonBedrockMantleInferenceAccess`, which allows calls to Claude in Amazon Bedrock.
3. Assign the permission set to Priya in the AWS account she'll call Claude from.

Assigning it creates the role in that account, named after the permission set. A model's first use in the account also needs AWS Marketplace permissions in the same permission set.